**Go service here, still on `client.Beta.Skills`. A coworker says the Claude Skills API left beta. What's the equivalent call now, and is it different in our Java and PHP services?**

Your coworker is right: the Skills API, which manages Agent Skills, needs no beta header anymore. To migrate, stop sending `anthropic-beta: skills-2025-10-02` and switch each SDK client to the non-beta namespace:

| SDK | Beta namespace | Replacement |
| --- | --- | --- |
| Go, C# | `client.Beta.Skills` | `client.Skills` |
| Java, Rust | `client.beta().skills()` | `client.skills()` |
| PHP | `$client->beta->skills` | `$client->skills` |
| Python, TypeScript, Ruby | `client.beta.skills` | `client.skills` |

The move is optional, since requests carrying the header keep working with the beta response shapes. Dropping it changes field names and delete behavior, so plan those edits for the same change.